`APITimeoutError` signals a timed-out request in the Anthropic Python SDK. Because it is a subclass of `APIConnectionError`, the exception for an API that can't be reached, a handler written for `APIConnectionError` catches timeouts too. For more detail on an `APIConnectionError`, read its `__cause__` attribute, which holds the underlying exception: if the error was caught as `e`, that is `e.__cause__`.